**Finding which agent and version a deployment uses**

To see which agent a Managed Agents deployment is bound to, look for an ID beginning with `agent_` paired with a version number. Anthropic's example reply from the beta Claude API endpoint Unpause Deployment gives the reference as `{"id": "agent_011CZkYpogX7uDKUyvBTophP", "type": "agent", "version": 1}`, which points to version 1 of that agent. This reference is the value of the top-level `agent` field in the `BetaManagedAgentsDeployment` object.